**Getting a new computer on Monday**

Hannah, a budget officer, has to hand in her old computer and is thinking of pasting her important Claude chats into documents, because she sees no way to take them along.

Claude Desktop connected to Claude for Government can export her data to a zip file that she imports on the new computer. The **Export…** button is on the **Import & export** page in **Settings**. When the page or the button is missing, the likely causes are an out-of-date app or an organization that hasn't turned on export and import. Hannah should update Claude Desktop to the latest version. If it's still missing, she asks her administrator to turn on **Export and import between computers**. The zip file isn't encrypted, so anyone who has it can read it, including any passwords or keys written in her data.